**Q: Session budgets, web search config, skills from GitHub. Minimum C# SDK version for all three?**

You need version 12.42.0 of the Anthropic C# SDK, because the features landed in two releases.

Version 12.40.0 (2026-08-07) added support for session budgets, the advisor tool, pinned inference location, and skills auto-loading from GitHub. Version 12.42.0 (2026-08-19) added Managed Agents web search config and self-hosted sandbox memory. If web search config is not a requirement, 12.40.0 covers the other two.

Be careful with units when setting a Managed Agents budget: the amount is in cents, so "500" means $5.